**Unsure whether a result got through?**

When the connection fails partway through sending a tool's output, the client may not know if the server received it. Sending a duplicate does no harm in a Claude Managed Agents (beta) session with async tools, because a second result has no effect on the call. Skipping the retry could leave the call waiting. So after a network error, a 429 or a 5xx status, send the result, for example the `user.custom_tool_result` event, again.